Between events, a C# client of Claude Managed Agents (beta) has to remember two things about custom tool calls. The first is which calls it allowed but cannot run until the server's echoed confirmation arrives. Running them later takes the whole event, so they go in a `Dictionary<string, BetaManagedAgentsAgentCustomToolUseEvent>`. The second is which calls have a result already. An ID is enough for that check, so a `HashSet<string>` serves.

```csharp
Dictionary<string, BetaManagedAgentsAgentCustomToolUseEvent> approved = [];
HashSet<string> closed = [];

approved[call.ID] = call;              // allowed, waiting for the echo
closed.Add(result.CustomToolUseID);    // a result exists
```